**Q: Out of the box, what can code inside the quickstarts OpenShell sandbox reach and write?**

Very little. In the OpenShell demo for Claude Managed Agents in anthropics/claude-quickstarts, the only host a sandbox can reach is `api.anthropic.com`, and on that host it is limited to six routes. Four of them act on the sandbox's own session. The other two act on work items, the queue entries a session gets when it has something to run, in the sandbox's own environment. Every other host is out of reach.

On the filesystem, writes are allowed under `/workspace` and `/tmp` only. NVIDIA OpenShell enforces both limits from the demo's `policy.yaml`.